To print a message such as "Processing request" from a Rust MCP (Model Context Protocol) server on the STDIO transport, direct it to standard error. Standard output is off limits there, because writing to it corrupts the JSON-RPC messages. The Rust macro that targets stderr is `eprintln!`, so a line that would have used `println!` becomes:

```rust
eprintln!("Processing request"); // writes to stderr
```